**Why a pull request number disappears from a Claude Code status line**

After a branch's pull request is merged or closed, Claude Code stops sending its details to the status line script. The same applies to a GitLab merge request, which is supported from v2.1.234. The details are also missing until an open request has been found for the current branch. While one is open, the review state (`review_state`) or the kind (`kind`) can still be left out on its own. This data lives in the `pr` object.

```bash
jq -r '.pr.review_state // empty'
```